**Case sensitivity of headers in MCP Streamable HTTP**

Case sensitivity in the Model Context Protocol (MCP) Streamable HTTP transport, protocol version 2026-07-28, differs between the two halves of a header. Header names, which RFC 9110 calls "field names", are case-insensitive, and clients and servers MUST use case-insensitive comparisons for them. Header values, such as method names, are case-sensitive. In `Mcp-Method: tools/call`, for example, the name `Mcp-Method` is matched without regard to case, while the case of `tools/call` matters.